**Q: Isn't Cox Automotive just a software vendor for car dealers?**

No, dealers are one of five groups it serves. Anthropic's case study says Cox Automotive tailors solutions for car shoppers, auto manufacturers, dealers, lenders and fleets. It draws on first-party data and is fed by 2.3 billion online interactions a year. The brand portfolio includes Autotrader, Kelley Blue Book, Manheim, vAuto, Dealertrack, NextGear Capital, CentralDispatch and FleetNet America. The case study describes Cox Automotive, which uses Claude in Amazon Bedrock, as the world's largest automotive services and technology provider.